# Case study: a help desk agent with quiet mornings and slow replies

Consider a help desk agent on the Claude Messages API with a long system prompt and many tool definitions. Two delays bother its builders: the first ticket of the day, and the moment a customer returns after a pause. Prompt caching, which lets the API resume from a stored prompt prefix, has a separate answer for each.

The first ticket meets an empty cache. Pre-warming addresses it by loading the system prompt or tool definitions beforehand with a `max_tokens: 0` request, which can reduce the cache-miss penalty and the time-to-first-token of that opening interaction.

The builders' draft reused the top-level `cache_control` field from their chat code. That is automatic caching, and it sets the breakpoint on the last block, here the throwaway `"warmup"` message. An entry keyed to that placeholder is no use to a real ticket. They switched to an explicit breakpoint on the system prompt, the last block that warm-up and real requests have in common. They also copied the production thinking configuration and `output_config.effort` into the warm-up, since both are rendered into the prompt and differing values can produce an entry that is never hit.

Returning customers are a lifetime problem. The default entry lasts 5 minutes, and a customer in a long stored conversation may take longer to answer. The agent also hands diagnostics to a side-agent that runs beyond 5 minutes. Both are examples for the extra-cost 1-hour cache (`"ttl": "1h"`), which suits reuse gaps between 5 minutes and an hour, latency-critical follow-ups that may come after 5 minutes, and better rate limit utilization, as cache hits aren't deducted against the limit.